# Code review: a Claude Code host script on Bedrock

A platform team runs Claude Code on Bedrock, gives every session its own config directory, and submitted this Bash setup for review.

```bash
# shared environment for developers and jobs
export ANTHROPIC_MODEL="$TEAM_MODEL"

# batch job; the scheduler may send SIGTERM
claude -p "$TASK"
status=$?
[ "$status" -ne 0 ] && report_crash "$status"
```

**Model variable.** The stated aim is a team default that developers can change for themselves. `ANTHROPIC_DEFAULT_MODEL`, added in Claude Code 2.1.236 (August 19, 2026), fits that aim. It sets the model for new sessions, and, unlike with `ANTHROPIC_MODEL`, a developer's `/model` pick overrides it and persists across restarts.

**Exit handling.** `claude -p` is print mode. When print/SDK mode receives SIGTERM, it terminates running commands and exits with code 143, so the script should treat 143 as a requested stop. Version 2.1.236 also stopped recording an interrupted turn or synthetic tool denials before that exit, so cleanup code should not search for them.

**Transcript directory.** Because each session has a separate config directory, this host can use the optional `CLAUDE_CODE_PROJECT_DIR_NAME`, available since 2.1.234 (August 17, 2026), to give the per-project transcript directory a short name.

**Auto mode.** If these sessions use auto mode, note that 2.1.236 gave its command classifier on Bedrock, Vertex AI and Foundry, and with telemetry disabled, the same defaults as on the Claude API, including severity-scored classification.

```bash
export ANTHROPIC_DEFAULT_MODEL="$TEAM_MODEL"
export CLAUDE_CODE_PROJECT_DIR_NAME="job"

claude -p "$TASK"
status=$?
[ "$status" -ne 0 ] && [ "$status" -ne 143 ] && report_crash "$status"
```